**Curve shape and the decision it supports**

The shape of an effort curve summarizes a Claude API effort sweep, in which one sample runs at several `output_config.effort` levels. Flat means the lower setting handles this workload. Steep means the higher setting earns its cost, with a measured number behind that claim. Mixed means certain tasks flipped between settings; those tasks are named, and they become candidates for re-running failures at higher effort or for varying effort per user turn.